**Q: How do I turn fast mode off for Claude Opus 5.6? We use both the Messages API and Claude Managed Agents.**

Omit the setting in each place. On the Messages API, delete the `speed` parameter (`Speed` in C# and Go). If you send the `fast-mode-2026-02-01` beta header, delete that as well. A standard-speed request body looks like this:

```json
{
  "model": "claude-opus-5-6",
  "max_tokens": 4096,
  "messages": [{ "role": "user", "content": "..." }]
}
```

Claude Managed Agents keeps the setting on the agent, inside its `model` object (`Model` in C# and Go). Remove `speed` from that object to run the agent on Claude Opus 5.6 at standard speed.